**Pre-filling the Google account chooser in Claude Desktop on 3P**

Administrators can have Google's account chooser filled in ahead of time and the sign-in forwarded to their federated identity provider when users of Claude Desktop on 3P authenticate to Google Cloud's Agent Platform (formerly Vertex AI). One value can serve many devices, since the app replaces `{username}` with the OS login name. From version 1.12603.0, the string key that carries this hint is `inferenceVertexOAuthLoginHint`.